**Q: Which skills in Anthropic's Small Business plugin cover sales and marketing?**

A: Two groups of eight skills each cover that ground. The Sales & leads group contains call-list, crm-autopilot, grow-pipeline, lead-finder, lead-triage, outreach-composer, reactivate and speed-to-lead. The Marketing group contains ad-manager, canva-creator, content-strategy, growth-pulse, marketing-monday, review-reputation, seo-ai-visibility and social-content-engine. Together they make up 16 of the plugin's 44 skills. Among the requests that the README lists are "Who should I call?" and "Fill my funnel" under sales and growth, and "Is my marketing working?" and "What should I promote?" under marketing.